Customer data on the Monk Finance Platform is the subject of five tools, each with the word "customer" in its name: `get_customer`, `list_customers`, `list_customer_balances`, `get_customer_activity` and `get_customer_by_stripe_id`. Together they make up half of the ten tools named on the Claude marketplace listing for the Monk MCP server, which connects AI assistants to a user's Monk instance.